The AWS Serverless plugin in the Claude plugin marketplace has two prerequisites. The user needs AWS CLI credentials, and SAM CLI must be installed. The plugin is used to build, deploy, test and debug serverless applications on AWS from the editor, and SAM CLI is also one of the tools it supports for project scaffolding.